A teaching assistant, Lucía, builds a timeline viewer so that students can replay their Claude Code sessions from exported events. For a student who resumed Monday's session on Tuesday, the two days come out interleaved and some positions repeat.

Her viewer sorts on `event.sequence`, which Claude Code's OpenTelemetry events count per process, starting at 0. A session that is resumed without forking keeps its `session.id`, but its new events take `event.sequence` values from the process that resumed it. Within one session, a later event can therefore carry a lower value than an earlier one, or repeat a value.

The correct order uses two keys. Lucía sorts first by `event.timestamp`, and uses `event.sequence` only to order events that share a timestamp. Tuesday's events then follow Monday's regardless of which process produced them.